**Q: mcpdo refuses to call my tool because it requires task support. Is there a flag I'm missing?**

Yes, if the connection uses the legacy protocol era. In `mcpdo`, the experimental connection client shipped with the MCP Inspector, a plain `tools/call` on a legacy connection refuses any tool that requires task support. Add `--task` to send a task-augmented call:

```bash
mcpdo @my-server tools/call --task start_job size:=large
```

The flag applies to legacy servers only. On a modern connection, the server decides for each request whether to return a task, so `--task` changes nothing on the wire. To see which era you have, run `mcpdo connections/list`, which tags each open connection `[legacy]` or `[modern]`.